# Decision guide: making a GitHub repository read-only in Claude Tag

**Do you want this level?** Choose **Read-only** when Claude should read a repository but leave it unchanged. In channels, the Claude GitHub App keeps the ability to clone the repository and read issues and pull requests, and loses the ability to push, open pull requests or comment. Don't rely on it for one-to-one DMs from members who have connected a Claude account, since those run on the member's own account and the level doesn't apply.

**Is the repository eligible?** Grants made with **Every repository in** and repositories on a registered GitHub Enterprise host are always **Read and write**. Any other repository begins at **Read and write** when first granted, and an Owner or a Claude Tag admin can set it in **Organization settings > Claude Tag** under **Claude's access**.

**Where does the grant live?**

| Situation | Steps |
| :- | :- |
| Adding to a bundle (**Bundles** tab) | Click **Add** under **What's in it**, choose **Repository**, select the repository, select **Read-only** in the menu beside it, then click **Add**. |
| Already in a bundle | Open the **⋮** menu on the repository's row and select **Read-only**. |
| New pick for a place on the GitHub page (**Claude's connectors** tab > **GitHub**) | In the place's **Access** column, select the repository, select **Read-only** in the menu beside it, and click **Save changes**. |
| Already picked for a place on the GitHub page | Clear it and click **Save changes**. Select it again with **Read-only**, then click **Save changes** a second time. |

A place means **Slack** as a whole, a workspace or a channel.